A pending admin invite for `user@example.com` is the organization invite shown in the Claude API's example response to `GET /v1/organizations/invites/{invite_id}`, the Get Invite endpoint. The address `"user@example.com"` is the value of `email`, `"admin"` is the value of `role`, and `"pending"` is the value of `status`. The object also carries an array of strings, shown as `["string"]`, under the name `rbac_group_ids`.